**Where the cache marker goes in a long desktop session**

A travel agency's agent works through a booking application for dozens of turns, sending the same definitions and a growing history each time. The developer wants repeated content cached, and she tried attaching a marker to a single action's settings.

With the `computer_toolset_20260801` toolset on the Claude API, `cache_control` belongs on the toolset entry only. There it sets a prompt caching breakpoint at the toolset definition:

```json
{
  "type": "computer_toolset_20260801",
  "cache_control": { "type": "ephemeral" }
}
```

A second rule matters for the conversation history. Claude often issues several computer actions in one turn, which is called a batch action. If she places a breakpoint on any `tool_use` or `tool_result` block inside such a batch, it takes effect at the end of that batch. Marking the first click of three therefore gives the same breakpoint position as marking the last.